Generative AI engines were displacing traditional search as the way customers find brands, and JAKALA's clients had no established way to measure their visibility in them. Anthropic's case study describes a Findability Index that clients now use as a recurring KPI. The index is produced by JHorizon, JAKALA's proprietary product for measuring how visible a client brand is inside generative AI engines.